**I'm new to Claude Code plugins. I opened `/plugin` and the Discover tab is blank. Do plugin problems only show up while installing, or is there somewhere else to look?**

They can surface later too. `/plugin` is a command you type inside a running Claude Code session, and it opens an interactive panel. When a plugin or its marketplace (the catalog plugins are installed from) can't be found, read, or trusted, an install may stop with a message, but related messages can also appear afterward in the panel's **Errors** tab. The same kinds of problems can show up as an empty **Discover** tab, which is what you're seeing. Check the **Errors** tab for a message about the plugin or marketplace.